`assets-proxy.anthropic.com` is one of the Anthropic CDN (content delivery network) hosts from which the Claude Desktop app and claude.ai load application code and user content. The `*.claudeusercontent.com` origins belong to the same group, and they serve artifacts in those two apps. The CDN hosts include these two entries, so an administrator configuring a proxy or firewall for Claude Desktop or claude.ai should allow both of them.